Three details are requested for every message that Claude flags during batch content moderation: which message it is, which unsafe categories it breaks, and why it counts as a violation. The prompt collects them under the keys `id`, `categories` and `explanation`, and it instructs Claude to reply with a JSON object and nothing else. The requested shape is:

```
{"violations": [{"id": <message id>, "categories": [list of violated categories], "explanation": <explanation of why there's a violation>}]}
```

Those per-message objects all sit in a list under one key, `violations`.